# Two engineers discuss a Claude conversation that outgrew its cache

Priya and Tom maintain a chat service on the Claude Messages API. It uses prompt caching with one breakpoint, a `cache_control` marker on the final block of each request.

**Tom:** Most turns hit the cache, even though the final block is new every time. Why?

**Priya:** Earlier content never changes, and the system looks backward from the breakpoint for an entry that a previous request wrote. Say turn one wrote at block 10 and turn two has 15 blocks. It matches at 10, handles 11 through 15 fresh, and writes at 15. That pattern works whenever a turn adds fewer than 20 blocks.

**Tom:** Then the turn that jumped from 15 blocks to 35 broke it.

**Priya:** By one position. The lookback from block 35 covers 35 through 16, and our entry was at 15. Had that request also marked block 15, a second lookback window would have started there and found it.

**Tom:** Could I mark any block in the middle once I notice a large turn?

**Priya:** Only a prior write can be found, so a marker helps on that request only if an entry lies within its window. The safer habit is to add the second breakpoint closer to that position from the start. A write then accumulates there before you depend on it.

**Tom:** How many markers do we get?

**Priya:** Up to 4. Covering a jump of 20 or more blocks is one use. The others are finer control over what's cached, and splitting parts that change at different frequencies, like tools that rarely change and context that updates daily.